# What the Model Context Protocol Is

The Model Context Protocol, abbreviated MCP, is an open standard that Anthropic created so that AI applications can connect with tools and data sources. It is the standard underneath Claude's connectors. A developer builds an MCP server, a person adds that server to Claude, and what the person sees in Claude is a *connector*. The two terms therefore describe one integration from two sides: the developer speaks of an MCP server, and the Claude user speaks of a connector.

For an AI assistant such as Claude, MCP standardizes four things:

1. Connecting to external tools and services.
2. Accessing data from various sources.
3. Performing actions on behalf of users.
4. Maintaining security and user control.

An MCP server presents what it can do to Claude in three forms, called tools, resources, and prompts. These three categories are the vocabulary a developer uses when describing a server's capabilities.

Consider a company that makes a recipe-planning service and wants its customers to use that service from Claude. Its engineers write an MCP server that exposes the service's capabilities as tools, resources, and prompts. A customer adds the server to Claude, where it appears as a connector. Through that connector, Claude has a standardized route to the customer's recipe data and to the actions the server offers on the customer's behalf.

**Check your understanding.** Who created MCP? Anthropic did, as an open standard. What does a Claude user call an MCP server after adding it? A connector.